The `resources` array of a Claude Managed Agents session (beta) can hold many file entries, up to 500 files for each session. Every entry sets `type` to `"file"`, names a `file_id`, and may add a `mount_path` for its sandbox location. A three-file list in Python:

```python
resources = [
    {"type": "file", "file_id": "file_abc123", "mount_path": "/data.csv"},
    {"type": "file", "file_id": "file_def456", "mount_path": "/config.json"},
    {"type": "file", "file_id": "file_ghi789", "mount_path": "/src/main.py"},
]
```